**Footer of the claude-code-playground entry template**

The footer of `_template/README.md`, the README template for entries in the anthropics/claude-code-playground GitHub repository, follows the "Third-party notices" section and a horizontal rule. It reads:

```
Shared as-is as part of claude-code-playground. Not an official Anthropic product; no support or maintenance is implied. See the root README and LICENSE.
```

The repository is maintained by the Anthropic DevRel team and holds Claude Code setups, skills and demos.